**A shortcut link that gives Claude only one folder**

A support lead uses a link that opens Claude Desktop at **New**, pointed at her Cowork project's tickets folder. The task then can't reach the project's second folder, which holds reply templates.

Where an organization deploys Claude Desktop with its own model provider, a task on the computer started from **New** gets only that folder and the project's files if a link or another app has opened New at a project's folder since Claude was started, if a link gave words of the message, or if the folder is one that must be added again. If two projects share a first folder, the task gets the folder alone, and Claude isn't told.

She has two fixes: add the templates folder to the task, or start the task from the project's page.